# Questions and answers: unified Claude and local Cowork tasks

These answers apply to Claude Enterprise organizations with the HIPAA configuration applied. Cowork (local mode) refers to Cowork sessions that run in Claude Desktop on a member's computer instead of in the cloud.

**Does everything run in the cloud once a member has unified Claude?**
No. Tasks started in a conversation do. With Cowork also on for the member, two kinds of task can still run on the computer: a new scheduled task, and a new task in an existing local project.

**Can some members keep Cowork (local mode)?**
Yes. Set their role to **Custom**, then check each custom role they hold. Cowork must be included and **Chat and Cowork unified** must be left out. Roles on **All capabilities** or **All generally available** include **Chat and Cowork unified**.

**What is in a local task folder?**
It holds one task's transcript, uploaded files, and outputs. Each task has such a folder within `local-agent-mode-sessions` in the Claude Desktop data folder.

**Do old local tasks stay put after unified Claude is turned on?**
Cleanup carries on as before. Claude Desktop permanently deletes Cowork (local mode) tasks whose inactivity exceeds `cleanupPeriodDays`, a Claude Code setting that defaults to 30 days. Ask members to copy what they need out of their task folders, to a place your records policy allows, before an Owner turns on unified Claude.

**Is any task folder exempt?**
Folders for background sessions that Dispatch created aren't removed by the cleanup. They stay until you delete them.